**Architecture decision record: replacing Claude Opus 4.8 in a news-briefing tool**

*Context.* The tool writes daily briefings from a long cached style guide plus fresh articles. Editors want a model whose background knowledge is more recent. The measure for that is the reliable knowledge cutoff, the date through which a model's knowledge is most extensive and reliable. For Claude Opus 4.8 it is January 2026, the same month as its training data cutoff.

*Options.* Every candidate has a 1M-token context window and 128K max output. Prices are input / output per million tokens (MTok), and effort is the default on the Claude API.

| Model | Base price | Cutoff | Effort | Thinking | Cache read, share of base input |
| :-- | :-- | :-- | :-- | :-- | :-- |
| Claude Opus 4.8 | $5 / $25 | Jan 2026 | `high` | Adaptive | 10% ($0.50 / MTok) |
| Claude Fable 5.2 | $8 / $40 | Jun 2026 | `high` | Adaptive (always on) | 2.5% |
| Claude Opus 5.6 | $4 / $20 | Oct 2026 | `medium` | Adaptive (always on) | 5% |
| Claude Sonnet 5.6 | $2 / $10 | Oct 2026 | `medium` | Adaptive (always on) | 5% |
| Claude Haiku 5.5 | From $0.10 / $0.50 | Jun 2026 | `medium` | Adaptive | 10% |

*Observations.* All four current models have later cutoffs than Claude Opus 4.8, and only Claude Fable 5.2 has a higher base price. Its cached tokens are cheaper, though: 2.5% of $8 is $0.20 / MTok. The 2.5% share also covers Claude Fable 5.1, Mythos 5.2 and Mythos 5.1, and the 5% share covers Claude Opus 5.5 and Sonnet 5.5.

*Decision.* Trial Claude Opus 5.6, the current Opus model, and Claude Sonnet 5.6. Both reach October 2026 and cost less than the legacy model.